**Choosing a valid S3 name for customer-owned storage**

A name like `acme-claude-retention` fits the format for Enterprise Frontier Safeguards customer-owned storage (beta): only lowercase letters, digits and hyphens, between 3 and 63 of them, with a letter or digit at each end. Names containing a dot don't qualify. Global uniqueness is also required, and when the setup file from the Claude Console creates the Amazon S3 bucket, none of your existing bucket names may be reused. The Admin API takes this value as `bucket_name` inside `provider_config`.